**Where an agent's runtimes and packages come from**

Common languages, databases, and utilities are already installed when a Claude Managed Agents (beta) session starts in a cloud environment on Anthropic-managed infrastructure. That starting set disappears if the agent's tools run on your machines, and any runtime or package the agent needs must then be supplied by your worker, the program that executes its bash and file tool calls. This is how a self-hosted sandbox behaves.